**Reads, no-ops and early refusals in Claude Tag**

A sync job that reads Claude Tag settings and resends values identical to the stored ones adds no audit events, unless one of those unchanged writes sends a secret. A call turned away before anything is stored is just as silent. These cases fall under the Activity Feed's exclusions for the beta Claude Tag API, available to Claude Enterprise organizations: `GET` requests, requests with no effect and no secret, and requests refused before storage.